`claude-platform` is the `service.name` value to filter on in your observability platform when looking for Claude API OpenTelemetry spans. To produce some, send a Messages API request from playground or your application, or start a Managed Agents session, in a workspace that the destination (your registered OTLP endpoint) covers. In the Claude Console, the OpenTelemetry settings page should then show **Healthy** in the **Delivery** column, which can take about a minute. If it shows **Failing**, hover over it to read the last error.